A predecessor already configured a trusted certificate on the agent server of a hotel housekeeping app. Now a second one arrives: the company's own certificate authority, which signed the mail server's certificate. The new administrator is tempted to point the setting at a fresh file.

Self-hosted Claude Managed Agents expects the authority to be added to the location that is already in use. On Docker Compose, if `.env` sets `SSL_CERT_FILE`, the certificate goes into the file that variable names. On Kubernetes, if `server.trustedCA.configMapName` is set, it goes into `ca.pem` in that ConfigMap, because other connections can use it.

Either way, the server needs a restart afterward, which fails any check that is running. On Docker Compose the restart command is `docker compose up -d --force-recreate cma-server`.